**Our objects are called `cma-onprem`. Does `earlierNames` keep everything under that name?**

*We first installed self-hosted Claude Managed Agents a long time ago, and newer instructions keep saying `cma-server`.*

Releases 0.15.0 and earlier use the name `cma-onprem` where later releases use `cma-server`. If your Kubernetes deployment was first installed on one of those releases, this line in the server values file keeps your objects' earlier names through every upgrade:

```yaml
earlierNames: true
```

It doesn't cover everything, though. The setting has no effect on the `cma-server` namespace or on the `cma-server-image` image. It does cover the server's Deployment and Service, the migration and environment Jobs, and the Secrets for the database password, inference credential, and server keys.